**Q: If I set `tool_choice` to `auto` and make my tool strict on Claude Opus 5.6, I still get a guaranteed call, right?**

No. With `auto`, Claude Opus 5.6 might not call the tool, so your code has to handle a response that contains no `tool_use` block. Parsing logic that assumes one is always present needs a branch for that case.

The setup you describe is still the right replacement for forced tool use, since the `tool_choice` types `any` and `tool` return a 400 error on Claude Opus 5.6. Use `auto` together with strict tool use or structured outputs, and state in the prompt when the tool applies, for example "Use the get_weather tool."